**How many kinds of `input_transformations` entry do I need branches for?**

Four, plus a default that does nothing. On the Claude API, with the beta header `thinking-binding-controls-2026-08-01` and a model that supports thinking, the documented pairs are:

| `type` | `reason` | Meaning |
|---|---|---|
| `thinking_dropped` | `prefix_binding_mismatch` | Content before the block isn't what it recorded. Yours to fix. |
| `thinking_mismatch_allowed` | `prefix_binding_mismatch` | Same, but the block was read unchanged and billed. Yours to fix. |
| `thinking_dropped` | `model_binding_mismatch` | This model can't read blocks from the producing model. |
| `thinking_dropped` | `organization_binding_mismatch` | Another account produced the block. |

The second pair occurs only where `prefix_mismatch_behavior` is unset, on some models. The last two aren't yours to fix. When an entry has a `type` or `reason` you don't recognize, ignore it.